`storage_attached_during_archive` is an error code that Archive Workspace, an endpoint in the Claude API's beta organization API, can return. It comes with HTTP status 409. The code is the value of `error.details.error_code` in the response body of a failed `POST /v1/organizations/workspaces/{workspace_id}/archive` request.